**Cursor rules for `GET /v1/files` with `managed-agents-2026-04-01`**

`GET /v1/files` lists files in the Files API, and it accepts the older `before_id` and `after_id` cursors when the request sends the header below and leaves out `files-api-2025-04-14`:

```
anthropic-beta: managed-agents-2026-04-01
```

Two limits apply. The older cursors can't be combined with `page` or `ids[]` in the same request, and later Managed Agents beta versions no longer offer this allowance.